**The unit of `limit_usd` and `previous_limit_usd`**

`limit_usd` and `previous_limit_usd` end in `_usd`, but on a `workspace_spend_limit_updated` activity they are measured in USD cents, not dollars. The activity belongs to the Claude Compliance API feed at `GET /v1/compliance/activities` and records a changed workspace-level API spend limit. A `limit_usd` of 50000 therefore means a threshold of $500 after the change, and a `previous_limit_usd` of 20000 means $200 before it.